**My understanding is that Anthropic's Playground plugin is mainly for cases where it's awkward to describe what you want in words. Have I got that right?**

Yes, that matches its stated purpose. The README for the Playground plugin says to use it when a user asks for an interactive playground, explorer, or visual tool for a topic. It adds that this holds "especially when the input space is large, visual, or structural and hard to express as plain text." The input space is the range of things the user could configure. A playground, which is a single HTML file with controls, a live preview and a copyable prompt, lets the user work through those options visually and then copy the generated prompt into Claude.